**Q: Which endpoint do the ZDR and HIPAA statuses for Claude's web fetch tool cover?**

They apply to `/v1/messages`, the Messages API endpoint, when a request uses the `web_fetch` tool. That is the one endpoint listed for these data handling terms. In practice, it means a Messages API call with an entry like this in `tools`:

```json
{"type": "web_fetch_20250910", "name": "web_fetch"}
```

For such calls, web fetch is eligible for zero data retention (ZDR), with restrictions applying to Covered Models, and it is not HIPAA eligible. The terms include a version condition: `web_fetch_20260209` and later use dynamic filtering, so by default they are not eligible for Legacy ZDR or EFS ZDR.